**Q: My lookup tool needs a username. Where do I tell Claude to hold off calling it until the customer has actually given one?**

You can write that condition into the tool's `description` in the Claude API tool definition, since the field can say when a tool may be called as well as what it does. The `get_customer_info` tool in the Claude Cookbook "Tool choice" notebook (published May 15, 2024, Python, `claude-haiku-5-5`) does this:

```python
"description": "gets information on a customer based on the customer's username. Response includes email, username, and previous purchases. Only call this tool once a user has provided you with their username",
```

The notebook then states the rule a second time in the system prompt: "Do not call the get_customer_info tool until a user has provided you with their username. This is important."